**Q: A script Claude runs for me in Claude Code stops with `unshare: unshare failed: Operation not permitted`. Is there a harmless toggle for this?**

There is a setting for it, but it isn't harmless. The error shows up on Linux and WSL2 when Bash sandboxing is on, the feature that confines Claude's shell commands to certain writable locations and reachable hosts. Programs that create user namespaces can fail inside those sandboxed commands, and this message is one form the failure takes.

The setting that addresses it is `sandbox.allowNestedUserNamespaces`. Its risk is direct: it can let code escape the sandbox. Weigh that against your need to run the program in a sandboxed command before you change the setting.